**How to look up a Bedrock agent with the Anthropic Terraform provider**

The Anthropic Terraform provider manages an Anthropic organization and its Claude Managed Agents resources as code. It is public beta software, and breaking changes may require updates to a configuration. Its `anthropic_beta_bedrock_agent` data source retrieves a Managed Agents `agent` on Amazon Bedrock.

1. Point the configuration at `anthropics/anthropic`, the only official source address for the provider, and run `terraform init` to install it from the Terraform Registry.
2. Supply `agent_id`, a String holding the unique identifier of the agent. No other argument is required.
3. Decide which version to read. Leaving out `version` returns the most recent one. To read a particular version, pass a Number, which must be at least 1.
4. Add `betas` only when extra values need to go in the `anthropic-beta` header. The argument is a List of String, and its values are sent on top of `managed-agents-2026-04-01`, which is always sent, and the `betas` set on the provider itself.

```hcl
terraform {
  required_providers {
    anthropic = {
      source = "anthropics/anthropic"
    }
  }
}

variable "agent_id" {
  type = string
}

data "anthropic_beta_bedrock_agent" "latest" {
  agent_id = var.agent_id
}

data "anthropic_beta_bedrock_agent" "first" {
  agent_id = var.agent_id
  version  = 1
}
```

Both blocks refer to the same agent. The block named `latest` has no `version` and so reads the newest version, while the block named `first` reads version 1. Neither block sets `betas`, yet both still send `managed-agents-2026-04-01` in the header.